The Anthropic account team is the contact for questions about whether a product needs user profiles, the Claude Platform records that attribute requests to individual customers. A developer whose end users cannot direct or prompt the model should ask the team before creating any profiles, where end users means people outside the company who use the product or service. Platforms that are unsure of their need should ask too, and those without an account team should ask Anthropic support.